An attached file whose Microsoft Purview label is blocked or unreadable is refused by Claude for Excel, PowerPoint, and Word under sensitivity label blocking (Enterprise plans). The user should attach another file, and the notice reads "Restricted by your organization's access policy and not uploaded". When the blocked label sits on the open document rather than on an attachment, the options are to work in another document or to contact the admin, and the task pane says "Claude is unavailable for this document".